**Q: Isn't Claude Code basically autocomplete with a chat box attached?**

It's neither autocomplete nor a chat window. Claude Code is an AI coding agent: it reads your actual codebase and works through real tasks end-to-end, including debugging, refactors, tests and pull requests (PRs). To do that, it edits files and runs your commands, and it asks permission before anything risky.

The way you use it follows from that. You hand it a whole task on the repo you're in, such as "The test in [file] is flaky — figure out why and fix it", with a real filename in place of the bracket. Both parts of that request, finding the cause and making the fix, go to Claude Code.